**Code Review and custom classifiers in organization rules: billing**

Code Review and custom classifiers can be used by a rule in a Claude Approvals organization policy, the shared policy file kept in `claude-config`. When a rule uses either one, you can be billed for runs in every repository that the rule matches. Observe mode, where the **Claude Approvals** check only shows what the rules would decide, doesn't remove those charges.